Priya runs a small app that drafts grant applications with Claude. She asks each nonprofit customer to paste an Anthropic API key into a settings field so that the nonprofit pays for its own usage. She would rather stop storing other organizations' keys.

Anthropic's linked billing, currently in beta, replaces that field. A customer links its own Claude Console organization to Priya's app through OAuth, signing in and approving the connection instead of copying a key. Her platform then holds a connection ID, never the customer's API key. Priya's app still runs Claude on the customer's behalf, and Anthropic bills the customer directly. Linking is open only to customers whose Console organization is billed directly by Anthropic. Priya starts by creating an OAuth app in the Claude Console and selecting "Bill and link to organizations."